**What is `anthropic_federation_rule_workspace` for, when the rule already takes a `workspace_id`?**

The rule's own `workspace_id` enables it in one workspace. Each `anthropic_federation_rule_workspace` resource in the Anthropic Terraform provider enables the same federation rule in one more, so a rule with its `workspace_id` set plus two of these resources reaches three workspaces.

Terraform also repairs these extra workspaces. If someone disables the rule outside Terraform in a workspace that one of the resources names, the next `terraform plan` shows the change, and the next `terraform apply` enables the rule there again. One exception applies: while `applies_to_all_workspaces` is `true`, the rule is enabled everywhere, and these resources only edit its `workspace_ids` list.